**Q: Closed the dialog after creating an Enterprise Admin API key in claude.ai. Can I view the secret again? And how do I recognize it?**

The full secret of an Enterprise Admin API key is displayed a single time, when you create the key, so you can't view it in full afterward. You can recognize the secret by its prefix, `sk-ant-api01-`. If you didn't save it, create a new key for your Claude Enterprise organization and delete the one you lost on the API settings page. This time, copy the secret as soon as it appears and put it in your secrets manager before leaving the screen.